Everything a regional theater's box-office platform runs is a YAML file in Git, layered with Kustomize. Its developer can run Helm on a workstation but wants the cluster to receive only files.

The MCP tunnel stack for Claude Enterprise supports that. Running `helm template` on the verified chart writes `rendered.yaml`, and after review that file can be deployed through Kustomize or directly:

```bash
kubectl apply -f rendered.yaml
kubectl -n mcp-tunnel rollout status deployment/mcp-tunnel
```

This choice fixes the certificate decision. Both `kubectl apply` and Kustomize need the **Your own server certificate** option; **Setup token** and **Your own CA** aren't available with them. The team creates a dedicated certificate authority, issues `tls.crt` and `tls.key`, stores them in the `tunnel-tls` Secret and sets `certificates.serverCertSecret: tunnel-tls` in `values.yaml`. That deployment has no setup component and no renewal job, so the team renews the server certificate before it expires.